Pattern-drafting sessions at a custom tailoring shop hold half-finished measurement sheets on disk and can sit unused for a week. The developer is about to start sandboxes after a database restore.

On self-hosted Claude Managed Agents, idle sessions can lose `/workspace` at that start unless workspace retention is `0`. First the developer records the usual value, if one was set: `CMA_SANDBOX_WORKSPACE_KEEP` in `.env` on Docker Compose, or `dispatcher.retentionDays` in each sandbox values file on Kubernetes. Then `0` goes into the files of the release being started, as a new line if none exists:

```
CMA_SANDBOX_WORKSPACE_KEEP=0
```

An exported copy of the variable overrides `.env`. In that case the exported value is the one to record, and the developer unsets it in the terminal that starts the servers and sandboxes.